**`/import` in Claude Code**

`/import` brings the configuration of a supported coding agent into Claude Code.

```text
/import
```

For instruction files such as `AGENTS.md`, it appends a copy to the matching `CLAUDE.md`, the file of persistent instructions Claude reads at session start. That copy is made one time. Beyond instructions, the command carries over the agent's MCP servers, commands, subagents, and skills. It applies only to coding agents that Claude Code supports for import.